**Retrieval Augmented Generation in Claude support chatbots: purpose and limits**

A support chatbot on the Claude API answers from context, the information that the application places in the prompt. Some of that context is static and some is dynamic. The simplest design sends all of it with every request. Once the amount grows large, that design can produce three problems: high costs, slower response times, and prompts that reach the context window limit.

Retrieval Augmented Generation (RAG) can improve performance and efficiency in this situation. An embedding model, such as one from Voyage AI by MongoDB, converts the information into vector representations. When a customer asks a question, the application dynamically retrieves the information relevant to that query and gives it to Claude, instead of including all possible context in every prompt. A customer of a car insurer who asks about coverage for electric vehicles would have the material on that topic retrieved, while unrelated material stays out of the prompt. The resulting system is more scalable and more responsive.

The reported gains come with a condition. In support systems with extensive context requirements, RAG has been shown to increase accuracy, shorten response times and lower API costs.

Embedding-based RAG also has a boundary. It is not sufficient for questions that need real-time information, for example an account balance or the details of a customer's policy. Those questions call for tool use, in which Claude signals that the application should run a tool with particular arguments and then answers from the result. Tool use is what lets the chatbot respond accurately with current data.